No follow-up to a portfolio review runs until the advisor accepts it, and each accepted one lands in a set spot in the markdown file. The comparison of current against proposed holdings goes where Step 4b directs, in the Before / After part of the drift analysis. An alternative rebalance approach is placed next to the draft plan it could replace. Further reads join the file's Further reads section, presented as the platform's own findings. Anthropic's Claude for Financial Advisors plugin gives Claude these instructions in its portfolio-rebalance-review skill.